How many tool definitions does it take to let an assistant run shell commands and edit files? A developer at a community radio station, automating playlist reports, has budgeted a week to write them all himself.

With Claude Managed Agents (beta), it takes one entry. Putting the type `agent_toolset_20260401` in an agent's `tools` list enables the prebuilt tools: bash, file operations, web search and more. Per-tool options go in that entry's `configs` list, where each object gives a tool's `name` and an `enabled` flag. In the Python SDK:

```python
from anthropic import Anthropic

client = Anthropic()

agent = client.beta.agents.create(
    name="Playlist Reporter",
    model="claude-opus-5-6",
    system="You write scripts that summarize radio playlists.",
    tools=[
        {
            "type": "agent_toolset_20260401",
            "configs": [
                {"name": "web_fetch", "enabled": False},
                {"name": "web_search", "enabled": False},
            ],
        },
    ],
)
```

Playlist summaries don't use the web, so these two `configs` objects switch off web fetch and web search. An agent should get only the tools it needs.